**Q: Am I right that the entity-compliance tracker distinguishes an entity's home state from states where it's only foreign-qualified?**

Yes. In Anthropic's claude-for-legal corporate-legal plugin, the entity-compliance skill gives each entity a `jurisdictions` list, and every entry has a `qualification` field set to domestic or foreign:

```yaml
    jurisdictions:
      - state: "[state]"
        qualification: "[domestic / foreign]"
        qualified_date: "[date or null]"
        agent_managed: false   # set true for international entities where a local agent handles compliance
        local_agent: "[name or null]"
```

Alongside it, `state` names the place and `qualified_date` records when the entity qualified there, or null. `agent_managed` is false by default and is set to true for international entities whose compliance a local agent handles, with that agent's name in `local_agent`. Each jurisdiction entry then carries its own `filings` list.